# Worked Example: Adding HTTP to an MCP Server That Runs on STDIO

A team maintains a Model Context Protocol (MCP) server on the STDIO transport and wants to serve it over HTTP too, following the stateless design of SEP-2575 (created 2025-06-18, status Final).

**Step 1: check what the transport changes.** Under SEP-2575, STDIO is stateless just as HTTP is, because the transport is meant to be an implementation detail and nothing more. The proposal reasons that functionality which fails to map cleanly from one version to another splits MCP into two different protocols. The team expects one protocol model on both transports.

**Step 2: locate the per-request values.** There is no handshake result to remember. `protocolVersion`, `clientInfo`, `roots`, `logLevel` and `clientCapabilities`, once negotiated at initialization, are placed by the SEP in each request's `_meta` fields under the `io.modelcontextprotocol/` namespace, using the specification's allowance for "purpose-specific metadata" reserved by schema definitions. One engineer asks why `protocolVersion` is not a top-level field. The SEP raised that point as an open question: `_meta` risks being overloaded, and required protocol-level fields might fit better at the top level, with optional or extension-provided values remaining in `_meta`.

**Step 3: keep RPC discovery.** The `server/discover` RPC works consistently over HTTP and STDIO, so the same interface serves both deployments.

**Step 4: consider a Server Card.** For the HTTP deployment, the MCP Server Card proposal (SEP-2127) defines a `.well-known/mcp.json` document for discovery. It fits HTTP well because it needs no auth and can be cached and indexed. SEP-2575 keeps the Server Card and `server/discover` on purpose despite their overlap, so the team publishes the card and aligns its content with the RPC's where applicable.